Eligibility for Anthropic's AI for Science Program centers on researchers attached to research institutions who work on high-impact scientific projects, with a particular focus on biology and life sciences. The program awards free API credits. When Anthropic evaluates an application, it looks at the team's credentials in two areas: the scientific subject of the project and AI. These credentials are weighed alongside scientific merit, potential impact and technical feasibility.